**Writing a Go service here. The run record says the trigger succeeded, but where is the agent's actual progress?**

A successful run of a Claude Managed Agents scheduled deployment (beta) creates an active session, and the run record holds that session's identifier. In Go the field is `SessionID`. C# spells it the same way, Java uses `sessionId`, PHP uses `sessionID`, and the API name is `session_id`.

The deployment run is the record of the attempt to start the session, so it tracks trigger success separately from the session's lifecycle. Once you have the ID, follow the agent's work through that session's events, which you can receive from the event stream or through webhooks.